Is it necessary to throw away a pytest suite or script that already evaluates a Claude app? Under the Claude API skill it is not, and the runner stays in place. What it does need is a review ahead of the hillclimb loop, the stage that tests new variants round by round. The review asks whether the runner can resume, backs off, caps each case's time, logs failures to a sidecar and gates harness changes, among other properties. The yardstick for all of them is `runner-scaffold.mjs`.